**Is Carta something I can hook up to Claude?**

Yes. Carta has a listing on the Claude marketplace at claude.com/marketplace/plugins/carta, where it appears as an integration with an "Add to Claude" option. The listing describes Carta as "the connected ERP and legal platform for private capital." That description matches the three groups the listing addresses: cap table customers, investors, and clients of Carta Law. Each group reaches different data through the integration, from ownership records and 409A valuations to fund performance and live legal matter data.